**What do the five `*Key` actions touch?**

*Total beginner with customer-managed encryption keys. I see key-related permissions on Claude Platform on AWS and can't tell whether they operate on Claude's side or on KMS.*

They operate on your organization's customer-managed encryption key (CMEK) registrations, meaning the record of which AWS KMS key ARNs are registered. None of them creates, changes, or disables a key in AWS KMS.

| Action | Route |
| --- | --- |
| `RegisterKey` | `POST /v1/organizations/external_keys` |
| `ListKeys` | `GET /v1/organizations/external_keys` |
| `GetKey` | `GET /v1/organizations/external_keys/{id}` |
| `UpdateKey` | `POST /v1/organizations/external_keys/{id}` |
| `DisableKey` | `DELETE /v1/organizations/external_keys/{id}` |

Despite its name, `DisableKey` removes the registration only, and it is rejected while any workspace still uses the key.